**Seeing who was denied, and with what encryption context**

The calling principal and, for cryptographic calls, the encryption context are two details that can explain a stubborn attach failure on Claude Platform on AWS. They matter when the usual checks on a customer-managed encryption key (CMEK) turn up nothing and attaching continues to fail. Both details appear in the denied `kms:` event recorded by CloudTrail in the key's account. Once the cause is fixed, retry by clicking **Save** once more.